Automatic conversation handling suits most tool loops, but some jobs need manual control. You might construct a tool result in your own code, add an extra message after a turn, or drop Claude's response and resend the request. Each of these is done by changing the messages held by the beta Claude SDK tool runner while your loop body is running; the exact method varies by SDK language. This move away from the runner's default state management is called taking over message history.